Resource leaks, missing database indexes, and queries or loops with no bound are all things Anthropic's Engineering plugin checks when it reviews a change. It also looks for N+1 queries, memory allocations that are unnecessary, and algorithmic complexity such as O(n²) in hot paths. In the anthropics/knowledge-work-plugins repository, the code-review skill groups these six checks under its Performance heading.